# Code review: detecting retired models with the Claude API

**Change under review.** A Python script checks whether models have been retired. It works on the JSON saved from the Claude API's List Models call (`GET /v1/models`, beta, with `BetaModelInfo` entries):

```bash
curl https://api.anthropic.com/v1/models \
    -H 'anthropic-version: 2026-10-21' \
    -H "Authorization: Bearer $ANTHROPIC_API_KEY"
```

The proposed check is:

```python
def is_retired(model, now):
    return parse_rfc3339(model["retires_at"]) < now
```

Here `parse_rfc3339` is the script's own helper that turns an RFC 3339 datetime string into a Python datetime.

**Comment 1: null values.** This crashes on any model without a date. `retires_at` is `null` for as long as a model's `lifecycle` is `active`, and also whenever no retirement has been scheduled.

**Comment 2: wrong signal.** Even with a null check, the comparison answers a different question. `retires_at` is the date on which retirement is currently planned, and that plan can change up to the moment retirement takes place. If a model is `deprecated` and its `retires_at` has already gone by, the retirement is overdue; it has not necessarily happened. The field that says a model is retired is `lifecycle`, whose stages are `active`, `deprecated` and `retired`.

**Comment 3: missing models.** The curl call above sends no `lifecycle[]` filter, so it lists only `active` and `deprecated` models. Retired models show up only when `retired` is requested explicitly through that query parameter.

**Suggested version.**

```python
def is_retired(model):
    return model["lifecycle"] == "retired"

def is_overdue(model, now):
    date = model["retires_at"]
    return (model["lifecycle"] == "deprecated"
            and date is not None
            and parse_rfc3339(date) < now)
```

With this split, a Claude Opus 5.5 entry (`id` `claude-opus-5-5`) reporting `lifecycle` `active` returns `False` from both functions.